**Q: `git status` is full of trace files and a generated HTML page after my `/claude-api build-eval` run. How do I keep that clutter out of the commit?**

The recommended way of committing the eval adds four patterns to `.gitignore`:

```
**/traces/
report.html
state.json
trajectory/
```

These cover output that is either derived or bulky. `traces/` holds the transcripts from the eval runs, and `report.html` can be regenerated with the claude-api skill's report builder. With those lines in place, what you stage is the runner, the inputs, the grader and the remainder of `.claude/hillclimb/<flow>/`, the eval's output directory. This list goes with the recommended option, which excludes transcripts. A separate option commits `traces/` too, for cases where the transcripts are evidence you want in the repo.